**`toolRunner(params)` parameters and return value**

`toolRunner(params)` in the Anthropic TypeScript SDK returns a `BetaToolRunner`. It accepts all standard message parameters except `compaction`, and adds three:

- `tools: Array<BetaToolUnion | BetaRunnableTool>`, the array of tools.
- `max_iterations?: number`, the maximum number of tool execution iterations.
- `thread?: false`, which sends the whole history with every request.

This beta method is called as shown, where `weatherTool` is a tool defined with a helper such as `betaZodTool`:

```ts
const runner = anthropic.beta.messages.toolRunner({
  model: 'claude-sonnet-5-6',
  max_tokens: 1000,
  messages: [{ role: 'user', content: 'What is the weather in San Francisco?' }],
  tools: [weatherTool],
});
```